**Q: One of my checks passes in every single benchmark run, with the skill and without it. Good news for the skill, surely?**

Not necessarily. The analyzer agent in the skill-creator plugin examines each expectation (a check, also called an assertion) across all runs, and it reads a result that always passes in both the `with_skill` and `without_skill` configurations as one that may not differentiate skill value. Its sample note is "Assertion 'Output is a PDF file' passes 100% in both configurations - may not differentiate skill value". The opposite pattern, always failing in both configurations, means the expectation may be broken or beyond capability. A highly variable result points to a flaky expectation or to non-deterministic behavior.